**Q: Connectors I'm not actively using cost nothing, right? I keep adding more to Claude and figured there was no downside.**

There is a cost once they're loaded. Each connector, meaning each service you've connected to Claude, takes up space in a conversation. With only a few connected services you'll rarely notice it. As your connector library grows, though, the combined overhead can cut into the room left for your actual work: documents, code, and conversation history. Claude's **Tool access** setting addresses this with three modes (Auto, Always available, and On demand) that control when and how connectors get loaded into a chat.